**Model lists in Claude Desktop on 3P with Claude Platform on AWS**

The model list for a Claude Platform on AWS connection in Claude Desktop on 3P is filled in one of two ways, depending on the authentication method. With an API key or a helper script (a script on the device that prints the key), Claude Desktop finds the models that the workspace offers. With AWS sign-in or an AWS profile, you list them yourself, adding at least one under **Models**. The IDs match those on the Claude API, for example `claude-sonnet-5-5`.